Each month, Helen from engineering operations works out which department used how much Claude Code by matching user IDs against a spreadsheet. People change teams, and the spreadsheet is always behind.

Claude Code's OpenTelemetry export can carry the team label itself. The `OTEL_RESOURCE_ATTRIBUTES` environment variable adds custom attributes, written as comma-separated key=value pairs. The platform team would set:

```bash
export OTEL_RESOURCE_ATTRIBUTES="department=engineering,team.id=platform,cost_center=eng-123"
```

Other teams use their own values. By default Claude Code places these attributes in the OTLP resource block and on metric datapoints and events, so Helen can tell teams and departments apart directly in her backend.

Only US-ASCII characters are allowed, without whitespace, so a space in a value is written as `%20`. Labels like these are a good fit because they have few distinct values, whereas high-cardinality values on datapoints raise storage cost in the metrics backend.